The /approved-tools command, introduced in Claude Code 0.2.26, was for managing tool permissions. That release of Anthropic's terminal coding tool also added word-level diff display for improved code readability and fuzzy matching for slash commands. An earlier release, 0.2.21, had already listed fuzzy matching for /commands as its only change.